**Our app generates long itineraries with Claude and I can't shorten them. Any way to make the wait feel better?**

Stream the response. Streaming is a Claude API feature that lets the model start sending back its output before all of it is complete. Your users can begin reading the opening of the itinerary in real time, which can significantly improve the perceived responsiveness of the app.

Your code gains something too. With streaming enabled, you can handle the output as it arrives, updating the interface or running other tasks in parallel. The metric that's particularly relevant here is time to first token (TTFT): the time from sending the prompt until Claude generates the first token.